**`EACCES` when the MCP Inspector saves in Docker**

Saves that fail with `EACCES` on a Linux host can come from how `/home/node/.mcp-inspector`, the data directory of the MCP Inspector container (`ghcr.io/modelcontextprotocol/inspector`), is mounted. A host directory that is bind-mounted there in place of a named volume retains the ownership it has on the host. Two fixes exist: change the directory's owner to uid `1000` with `chown`, or run the container under the host user's ids by passing `--user "$(id -u):$(id -g)"`.